Once Anthropic has verified an organization through a program such as the Cyber Verification Program, which platforms offer it Claude Mythos 5.2? Amazon Bedrock does, through an inference profile ID on the `bedrock-runtime` endpoint. So do the Claude API, Claude in Microsoft Foundry (on Anthropic infrastructure), and Claude Models on Google Cloud in its Anthropic managed and Google managed forms. Outside Bedrock, these platforms all use the ID `claude-mythos-5-2`.